A product manager's competitor slide lists five companies in a table. It works for reference, yet nobody in the room can tell at a glance who is large and who is growing.

Claude for PowerPoint can turn that table into a two-by-two matrix, a quadrant chart that shows relative positioning. She names the axes and says what to plot: "Turn this table into a two-by-two matrix with revenue scale on the x-axis and growth rate on the y-axis. Plot each company based on the data in the table. Create icons for each company." Claude builds the quadrant chart from native shapes and positioned labels. Everything remains editable, so she can reposition labels, adjust the axes, or add a new company later without rebuilding the visual.